Dana edits a neighborhood newsletter and likes drafting with an AI model, but the topics she covers change week by week. She wondered when Claude became able to look things up online so that its answers could reflect what had happened lately.

Anthropic announced that capability on March 20, 2025, under the headline "Claude can now search the web." The feature, called web search, lets Claude search the internet, and the stated aim was to provide more up-to-date and relevant responses. Anthropic described it as expanding Claude's knowledge base with real-time insights, so that answers rest on more current information. For an editor like Dana, March 20, 2025 is the date when searching the internet from a Claude conversation was first announced.